**Q: We're writing a backend job that schedules Zoom meetings the same way every time, with no agent involved. I assumed that since the Zoom plugin is for Claude, we should go through `zoom-mcp`. Is that right?**

A: No. The Meeting Automation guide in the Zoom plugin, a partner-built Claude plugin in Anthropic's knowledge-work-plugins repository, says to stay on the Zoom REST API when the primary goal is deterministic backend automation. Your job fits that description, and the guide lists `zoom-rest-api` as the primary skill. It describes `zoom-mcp` as an optional alternative for AI-driven tool workflows. The guide routes you there when the primary goal is AI-agent tool invocation, and its example is natural-language meeting management. The choice depends on your main goal: fixed backend logic points to REST, and an agent calling tools points to `zoom-mcp`.